Making Claude act as a specialist from the first day calls for domain knowledge, access to existing tools and agents for particular jobs. Anthropic supplies these as skills, which carry domain knowledge and best practices; tools, which link Claude to what a team already uses; and sub-agents, which take specific tasks from start to finish. Packaged together with workflows in one install, they form what Claude Cowork calls plugins.